Knowing when an Enterprise Admin Console organization sign-in will run out lets a developer renew before Claude Code stops starting. Early renewal means running `claude auth login` in a terminal and choosing the organization. For an automated job built on the Agent SDK or on JSON output, the date is in any result message, in the `credential_expires_at` field. A person at the terminal finds it with `claude auth status --text`.